`state/demo/` is the working copy of the policy tree in the openshell-policy demo of anthropics/claude-quickstarts. `make keys` creates it by copying `policy/`, and every `make` target uses the copy while it exists, so the demo never changes the tracked `policy/` tree. Remove `state/demo/` before you start on your own profiles. `make check` and `make sign` say when they are reading the copy, and they fail if `policy/` has changed since the copy was made. `agentpolicy status` prints the policy directory and ledger it used.